# How to Finish a Reply Drafted with `/legal-response`

These steps are for a legal team member who has a draft from the `/legal-response` skill in Anthropic's Legal Productivity Plugin (GitHub repository anthropics/knowledge-work-plugins). Suppose a business team has asked for an NDA, and the draft came from this command:

```
/legal-response nda
```

**1. Edit the wording where it needs it.** The reply was built from a template, which is reusable response text with variable placeholders. Because the skill regards templates as living documents, it tells Claude to suggest updating the template whenever you change a templated response. The stated purpose is to let the template improve over time.

**2. Have the reply reviewed.** The skill gives no legal advice, and it says qualified legal professionals should review generated responses before they are sent.

**3. Move the text into email.** If email is connected via MCP, the skill has Claude offer to create a draft email containing the response. That offer depends on the connection being in place.

**4. Work through the closing list.** The output ends with a numbered section in this form:

```
### Follow-Up Actions
1. [Post-send actions]
2. [Calendar reminders to set]
3. [Tracking or logging requirements]
```

The first entry covers what to do once the reply has gone out. The second names the reminders to put on the calendar, and the third records whatever has to be tracked or logged.